**Q: My MCP server supports an extension, but the connecting client doesn't. Whose job is it to deal with that, and what are the options?**

It's yours, as the side that supports the extension. The Model Context Protocol calls this graceful degradation: when one peer supports an extension and the other doesn't, the supporting side needs to do one of two things.

The first option is to fall back to core protocol behavior. A server with UI-enhanced tools, for instance, should still return meaningful text content. The second, for a mandatory extension, is to reject the request with an appropriate error. A server that requires a specific authentication extension can refuse clients that lack it.

The rule is symmetric, so a client whose server lacks the extension has the same two choices.